**Do the MCP converters quietly skip things Claude can't accept?**

*Reviewing a pull request that uses the Anthropic TypeScript SDK's beta MCP helpers with no try/catch. The author says odd content just gets dropped. True?*

The author is mistaken for two of the helpers. `mcpMessages()`, which converts a Model Context Protocol (MCP) prompt's messages, and `mcpResourceToContent()`, which converts a resource into message content, both throw `UnsupportedMCPValueError` when they meet a value that the Claude API doesn't support. A resource link is one such value, and an unsupported MIME type is another. Those two calls are the ones that need error handling.

`mcpResourceToFile()` is different: it accepts any MIME type, so `anthropic.files.upload({ file: mcpResourceToFile(fileResource) })` is not limited by the resource's type at the conversion step.